Combinations, in a measured latency search for a Claude API workload, are sets of latency changes switched on together. They come after the model x effort x thinking sweep. First, every change outside caching and that sweep is measured once. Then combinations of those changes are tried on the best configurations, where a configuration means one particular pairing of model, effort and thinking from the sweep.